# Incident review: tool calls that ran with no approval step

**Summary.** A team using Claude Managed Agents (beta) on the Claude API expected to approve its agent's tool calls. No approval was ever requested.

**Cause.** The agent had been created with `{"type": "agent_toolset_20260401"}` as its toolset entry and nothing more. The `default_config` field is optional, and omitting it enables the agent toolset with the API default permission policy, `always_allow`, under which calls run without a check. The default would have differed on Amazon Bedrock, where an agent toolset sent with no policy gets `auto`, or `always_ask` where `auto` isn't available.

**Fix.** The team rewrote its Python SDK creation call so that every tool in the agent toolset waits for approval:

```python
agent = client.beta.agents.create(
    name="Release Helper",
    model="claude-opus-5-6",
    tools=[
        {
            "type": "agent_toolset_20260401",
            "default_config": {
                "permission_policy": {"type": "always_ask"},
            },
        },
    ],
)
```

The policy is an object with a `type` field, and its position under `default_config.permission_policy` applies it across the toolset.

**Second finding.** The team also updated the existing agent to `always_ask`, yet two sessions kept running calls unchecked. Both had been created before the update, and running sessions keep their original toolset configuration. The team changed them by updating each session's tools.

**Third finding.** The agent had one custom tool, meaning a tool that the team's application executes itself. Custom tools also default to `always_allow` in the API, and the fix above covers only the agent toolset. Permission policies do extend to custom tools, but because the application is what runs them, it should check each call's outcome before running it. The team added that check to its handler.